**I set up prompt caching for Claude on Amazon Bedrock, but my very first request wasn't any faster. Did I break something?**

Probably not, because prompt caching works in two phases: a write and then a read. On the initial request, Claude has to process all of your content. While doing so, it writes to the cache the work it did up to the cache point, which is the marker you insert to show where the cacheable content ends.

The payoff arrives on follow-up requests. If the content before the cache point is identical, Claude reads the earlier work from the cache and skips reprocessing it. Send the same request again within the cache's 5-minute lifetime and compare that second call instead of the first.